An engineering manager, Ingrid, keeps an eye on her team's token use. She watches a senior developer ask Claude Code to "fix the login bug" and wait while Claude searches the repository, even though that developer wrote the login module and knows exactly where the bug sits.

Claude Code is able to search a codebase on its own, so the prompt still works. But when the developer already knows the relevant file, saying so is faster and uses fewer tokens. Ingrid suggests a team habit: whenever the location is known, point at it with `@` and the path, as in `@src/auth/login.ts`. When the location is unknown, nobody needs to go digging first. The developer can describe what is wanted and why, and let Claude figure out where the change goes.